A language-learning app written in PHP has one Claude client for grading exercises, and the team wants that client's activity handled by a tracing setup it built specially for grading. Their current idea is to re-register the application-wide setup just before each grading call and swap it back afterwards.

The Anthropic PHP SDK offers a direct option. Its `Anthropic\Client` constructor accepts an `openTelemetry` argument, and the `tracerProvider` key inside it makes that client use a specific OpenTelemetry tracer provider, the object that handles spans (records of traced operations):

```php
use Anthropic\Client;

$client = new Client(
    openTelemetry: ['tracerProvider' => $tracerProvider],
);
```

The value `$tracerProvider` is the provider built for grading, for example an `OpenTelemetry\SDK\Trace\TracerProvider`. The grading code makes its Claude API calls through this `$client`, which removes the need for swapping.